**Q: Is there anything in the Claude marketplace for portfolio analysis? I do quant work and don't know what to search for.**

Search for Pyvar Portfolio Analytics. It is a plugin listed in the Claude marketplace, and it offers 50 portfolio-analytics functions. The marketplace files it under two categories, Finance and Finances. Its listing sums up the functions in one line: "50 functions: Markowitz/BL/risk-parity, Sharpe/Sortino, Brinson, FF5, PCA, HMM, ESG". In that line, BL stands for Black-Litterman and FF5 refers to a Fama-French factor model. The listing has an Add to Claude link for adding the plugin.